The self-hosted worker in Claude Managed Agents (beta) does not restore a file of a `read_only` memory store on its own after something changes it locally. Later tool calls read the changed file for as long as the worker serves the session. One exception applies: if that file gets a new version in the store during that time, the worker's next sync overwrites the local file with it. To prevent local changes, disable the `bash` tool for that agent and give it no custom tools or MCP servers that write to the sandbox's filesystem.